**Telling the Claude API which workspace a request belongs to**

Before shipping a C# service that calls Claude, check what kind of API key it uses. If the key is a service account key or a personal key and its scope is the organization, requests have to carry the workspace ID as well. The Anthropic C# SDK lets the workspace be chosen on a per-request basis, and the ID travels in the request header named `anthropic-workspace-id`.